**Do I link every AWS account and Google Cloud project we own, or only some?**

We have several, including one for internal experiments.

Only the ones whose requests carry user profile IDs, and all of those. This applies when you send Claude Platform user profile IDs, which identify each end customer's traffic, to Amazon Bedrock or Claude Models on Google Cloud (Google managed). Your company's own usage belongs in a different account or project, and that one can stay unlinked. If your internal experiments account sends no profile IDs, leave it out. The destination matters too: in Anthropic's Verification Portal, link to the organization that creates your user profiles and to no other.